A solo founder building a research agent for a real-estate newsletter would like a screen for browsing its results, and she asks whether that comes with the first version. With the `launch-your-agent` skill for Claude Code, it is not included by default. The repository's CLAUDE.md calls such a thing a "generated interface" and lists three forms it can take: graphical output, a results viewer over the Files/Sessions API, or a way to interact with the agent, whichever suits the need. The skill treats it as a standard tailored-extension offer, one of the upgrades suggested to fit her use case. It is never a default part of v0, the first scoped version of the agent. Building a UI on top of a Claude Managed Agents agent is fine by the same document and is not counted as a limitation.